**Sorting Claude Tag operations by what the channel keeps**

What should survive in a Slack channel points to the right Claude Tag operation:

- If the settings should go but the sessions and memory are still wanted, the operation is a channel reset.
- If settings, sessions, and memory can all be discarded permanently, the operation is removal.
- If the real aim is for Claude to stay away from the channel, change the channel's settings and turn Claude off, because removal doesn't guarantee that result.

Only Claude Enterprise organizations can use the Claude Tag API, which is a beta.